**Q: One of the run1-toml ports skips nulls in inline tables and says that mirrors Python. It does, doesn't it?**

It doesn't. Row 12 of the run1-toml difference report, in Anthropic's code-migration-kit-with-claude-code, found that Python's toml 0.10.2 skips None only in the scalar branch of `dump_sections`. For a None entry in an inline table, Python emits `k = "None"`.

Translation B, the scratch baseline, silently dropped null/undefined entries in `dumpInlineTable`, although its documentation claimed to mirror Python. Translation A, the rulebook port, kept the entry and emitted `k = "null"`. Since B lost data, the verdict was "rulebook right". Both translations share the `"null"` versus `"None"` text divergence, and the report recommended declaring it accepted as Amendment 7.